An organization-scoped key, that is, a Developer API key scoped to the organization, has to name a workspace on each Claude API request through the `anthropic-workspace-id` header. Omitting it yields a 400 `invalid_request_error`, and the message offers two fixes: add the header, or use an API key that is scoped to a workspace. The rule reverses for the Admin API, which manages an organization. Its requests refuse `anthropic-workspace-id`, so don't include the header there.